Claude Sonnet and Claude Haiku are offered on all seven Claude plans: Free, Pro, Max, Ultra, Team, Enterprise (self-serve) and Enterprise (sales-assisted). Claude Opus is offered on six of them, with Free as the one exception. The context window, meaning the amount of material a model can work with at once, is listed identically for every plan as up to 1M, with the actual size varying by model.